**Decision guide: checking changed work after Claude Code 2.1.274**

Claude Code 2.1.274 (September 17, 2026) adjusted three ways of finding out what has changed in code or in a published page. The right one depends on what is being checked.

**You want Claude to review code: use `/code-review`.** In this release the command switched to leaner inline review prompts in place of spawning many review subagents. The switch applied to every model that has no tuned settings of its own, and models with tuned settings were outside it. Seeing no crowd of subagents on an untuned model is the expected behavior.

**You want to read a cloud session's changes yourself: use the diff view in Claude Code on the web.** The view had compared only against the base branch. The release added a "Compare against" branch picker, so a session's changes can be diffed against any branch, such as a teammate's feature branch.

**You want Claude to know that an artifact was updated elsewhere: expect it to find out through the Artifact tool.** In local sessions, artifact watching stopped starting a turn when a new version was published from somewhere else. Claude learns of that version from a later Artifact tool result.

**You are about to publish and your copy may be out of date: publish and handle the stop.** From 2.1.274, a publish built on an older version of the artifact was stopped before being sent, and the newer page was provided so the changes could be merged.